The Claude Agent SDK Excel Demo, Anthropic's Electron spreadsheet sample for local development, has four prerequisites of differing weight. It needs a JavaScript runtime, either Node.js 18+ or Bun, and an Anthropic API key, which is obtained at console.anthropic.com. Python 3.9+ is needed for the Python agent examples that ship with the project. LibreOffice is optional, and its role is formula recalculation.